A team running a publicly released Claude model gets no fewer than 60 days of warning before Anthropic retires it. Customers with an active deployment of the affected model on the Claude API receive an email about the retirement. The announcement is also published ahead of time on the model deprecations page, which lists all API deprecations along with their recommended replacements.